Which organization and workspace is this terminal signed in to? A developer who switches between Claude API projects may lose track of where the `ant` CLI's login points after `ant auth login`. The CLI can confirm both the organization and the workspace on request, and it flags the case where an environment variable overrides that login. The command to run is:

```bash
ant auth status
```